**Policies come first, even mid-stream**

No toolset call runs ahead of its checks. Anthropic's Python and TypeScript SDKs call your URL policy, your file policy and your `confirm` approval callable beforehand, including when calls start before Claude finishes responding. Expect that an approval can be requested while the response is still arriving. That timing comes with early start for the beta browser and computer toolsets, which the tool runner enables through `stream` plus `run_tools_eagerly` (TypeScript: `runToolsEagerly`).